Hobbyist weather stations report in messy ways, so a data-sharing site's developer made its record format forgiving: many fields accept either a number or text, and many can be absent. She now has to slim the format down and wants to know which kind of flexibility is costly.

Her site uses structured outputs on Claude Platform with Claude Sonnet 4.6. The API compiles each JSON schema into a grammar, and on Claude 5.5 and earlier models two features drive the cost:

- **Union types**, written with `anyOf` or a type array such as `"type": ["string", "null"]`, are especially expensive because they create exponential compilation cost. A request allows 16 such parameters.
- **Optional parameters**, those not in `required`, each roughly double a portion of the grammar's state space. A request allows 24.

Giving a field one type and listing it in `required` removes it from both counts, which are totals across all strict schemas in the request.